**Failed sign-ins nobody attempted**

Yusuf reviews the identity provider's log at a law office and sees failed sign-ins for a paralegal who insists she typed nothing. The first one lines up with the moment she opened Claude Desktop that morning.

The office has **Auto-connect** (`oauth.autoConnect`) turned on for a managed MCP server set to **Bring your own client**. In Claude Desktop 20.10192.0 or later on Windows, this switch signs users in with their Windows account without a click. Claude Desktop tries the sign-in when the app starts, and again when an access token expires with no refresh token. The identity provider's log can show a declined try as a failed sign-in.

After a try that fails, Claude Desktop waits before trying again, for up to four hours. The paralegal can sign in with a click, as for any other server.